# Design note: modelling who made a key, who it acts as, and where it lives

A key inventory for a Claude API organization needs three separate columns, because the beta `BetaAPIKey` object (the key record returned by the Disable API Key endpoint) answers three separate questions.

**Who made it: `created_by`.** This field records the creating actor's `id` and its `type`, which is `"service_account"` or `"user"`. The column must be nullable. Legacy, workload-identity-federated and system-created keys have no recorded creator, and the value is `null` for them.

**Who it acts as: `principal`.** A principal is the User or Service Account whose identity the key acts under. For a User, the object has `type` set to `"user_actor"` and a `user_id`. A key that isn't bound to any principal has `null` here. Keep this apart from the creator column, and note the different vocabulary: a creator's type reads `"user"`, while a User principal's reads `"user_actor"`.

**Where it belongs: `scope`.** There are two shapes:

```json
{"type": "workspace", "workspace_id": "wrkspc_..."}
```

```json
{"type": "organization"}
```

The first ties the key to a Workspace. The default Workspace needs no special case in the schema, since its keys carry that Workspace's real ID just as any other Workspace's keys do. The second shape says the key has no Workspace at all, so the `workspace_id` column stays empty for those rows.

One validation rule follows. Organization scope is possible only for an Admin API key or a principal-bound key. A row with organization scope and a `null` principal should therefore be an Admin API key.